**On-call card: alerts from the Claude Tag sync job**

Use this card for a scheduled job that applies version-controlled settings to Slack channels with the Claude Tag API. The API is in beta and available to Claude Enterprise organizations only.

**Alert: an update returned `400`.**
Check whether the request set the reply mode to `null`. The reply mode decides how Claude takes part in a channel, and a stored one can't be cleared. Remove it from the request unless the configuration declares a value. Clearing a stored environment that is a restricted runner pool also returns `400`.

**Alert: the environment was refused with `runner_pool_restricted`.**
A restricted runner pool is open to only some members, and an organization owner chooses it in claude.ai. Treat the whole update as unsaved, because the API stores no settings from a request in which it rejects one. Send the other settings again without the environment, then pass the environment difference to an owner.

**Alert: every run finds new differences that nobody committed.**
Manual edits between runs are a possible cause. Ask an organization owner to turn on Claude Tag read-only mode, which stops most manual changes. The job needs no adjustment, as API requests aren't blocked by that mode.

**Report: Claude's session ended, or Claude answered somewhere new, after a run.**
Look through the run's changes for these three, and check for them before future syncs:

- A guest policy changed. This setting governs what Claude does while a Slack guest is present, and changing it can end running sessions.
- A stored `false` was cleared, which can turn Claude on.
- A `restrict` guest policy was cleared, which can let Claude answer while a guest is in the channel.